`claude plugin install <name>@<marketplace> --scope project` fixes the Claude Code error `Plugin "<name>" not cached at <path>` when the opened repository's `.claude/settings.json` enables the plugin. Run it in the shell, from the project, and use the plugin's key from `enabledPlugins` for the `<name>@<marketplace>` part:

```shell
claude plugin install <name>@<marketplace> --scope project
```

The last step happens inside the Claude Code session: type `/reload-plugins`.